`client.messages.create` in the Claude API TypeScript SDK can cache a large document automatically. The pattern below uses five parameters: `model` selects `claude-opus-5-6`, `max_tokens` is 16000, `cache_control` enables automatic prompt caching of the last cacheable block, `system` holds the document text, and `messages` carries the user's instruction. The first such call costs the full amount, and subsequent ones pay less for the cached portion.

```typescript
const response = await client.messages.create({
  model: "claude-opus-5-6",
  max_tokens: 16000,
  cache_control: { type: "ephemeral" },
  system: largeDocumentText, // e.g., 50KB of context
  messages: [{ role: "user", content: "Summarize the key points" }],
});
```